After her startup sells shares to investors before its first operating year, a finance lead is unsure where that money should appear in her projections. Two linkages in the formula reference of the 3-statement-model skill, which ships in the model-builder agent plugin of Anthropic's anthropics/financial-services repository, settle it:

```
Equity Raise:         ΔCommon Stock/APIC (BS) = Equity Issuance (CFF)
Year 0 Equity:        Equity Raised (Year 0) = Beginning Equity (Year 1)
```

The first line ties two statements together: the change in Common Stock/APIC on the balance sheet (BS) equals the equity issuance shown in cash from financing (CFF). The second ties two periods together: equity raised in Year 0 becomes beginning equity in Year 1. If her company raised 2,000,000 in Year 0, the same 2,000,000 appears as the increase in Common Stock/APIC, as the issuance in CFF, and as Year 1 beginning equity.